Should a veterinary clinic's appointment assistant get shorter answers or a better-reused prompt? Its developer can't decide, because his home-made log lumps all Claude API tokens together. The Usage and Cost Analytics API separates them. Every row returned by `GET /v1/organizations/analytics/usage` splits tokens into five quantities:

- `uncached_input_tokens`: input that was neither read from nor written to the prompt cache
- `cache_read_input_tokens`: input read from the cache
- `cache_creation.ephemeral_5m_input_tokens`: tokens written to the 5-minute cache
- `cache_creation.ephemeral_1h_input_tokens`: tokens written to the 1-hour cache
- `output_tokens`: what the model generated

These are the quantities that cost levers act on. Comparing cache reads against uncached input gives the real cache hit rate, and comparing input with `output_tokens` shows which side deserves attention. He needs a credential for this API, which individual accounts don't have.